In the Beauty Salon CRM by MakeBox plugin for Claude, client-had-a-reaction is the component for a client who reports symptoms following a salon service. The symptoms it names are burning, itching, swelling, a rash, blisters, sore eyes and trouble breathing. The services it names are color, bleach, lash, nail and wax, and it also covers other salon services.